# A welcome note to a new engineer on our Claude Managed Agents project

Hi Nadia,

Before you open the repository, here is the mental model for Claude Managed Agents, the beta Claude API feature our research assistant is built on.

You will work with two objects. An **Agent** is a saved configuration: a model, a system prompt, tools, MCP servers and skills. A **Session** is one run that points at that configuration. While it runs, the session streams events back to our code, and our code sends user messages and tool results in.

The work happens in two places. Anthropic's orchestration layer runs the agent loop. Separately, Managed Agents provisions a container for each session as the agent's workspace, and the tools execute there. When the assistant runs a bash command, writes a file or executes code, that activity is in the container belonging to that session. The loop itself is not in the container.

The order of calls follows from the two objects. A session can't exist without an agent to reference, and that agent must already be a `/v1/agents` object. We called `POST /v1/agents` once, when we set the project up. We call `POST /v1/sessions` every time someone asks a question.

One habit to avoid: passing `model`, `system` or `tools` as top-level fields of `sessions.create()`. Those fields belong to `agents.create()`, together with `mcp_servers` and `skills`. If you ever need a different model, prompt or tool list for a single session, Managed Agents lets you override the agent configuration for that session, and that is the route to take.

See you on Monday,
Owen